Suppose your organization edits the `env` block in managed settings in the middle of a Claude Code session. Claude Code applies the settings, and every such application makes it read its client certificate and private key from disk again, in addition to the read it performed at startup. The files in question are the mutual TLS (mTLS) pair whose paths are set in `CLAUDE_CODE_CLIENT_CERT` and `CLAUDE_CODE_CLIENT_KEY`.